The `advisor_20260301` definition for the Claude API advisor tool (beta), which lets an executor model consult a stronger advisor model, accepts three optional fields. `max_uses` caps advisor consultations per request. `max_tokens` bounds the advisor's total output on each call. `caching` sets cache control for the advisor's own prompt. This example sets all three, with illustrative numbers for the two caps:

```json
{
  "type": "advisor_20260301",
  "name": "advisor",
  "model": "claude-opus-5-6",
  "max_uses": 3,
  "max_tokens": 2048,
  "caching": {"type": "ephemeral", "ttl": "5m"}
}
```